The synchronous Messages API sets the standard limits for Claude Opus 4.7 (`claude-opus-4-7` on the Claude API). A request can use a context window of 1M tokens, and the response can contain at most 128K output tokens. Accepted inputs are text and images, while the output is text. The 128K figure is specific to synchronous requests; the Message Batches API has a separate, higher output limit in beta.